**Q: What language are `--transform` expressions in, and what is the root when I list things with `ant`?**

The value is a GJSON path, so Anthropic's `ant` CLI extracts fields without `jq`. On list endpoints the root is each item, not the response envelope that wraps the items. Write the path as if you held a single object:

```sh
ant beta:agents list --transform '{id,name,model}' --format jsonl
```

This prints the `id`, `name` and `model` of every agent in Managed Agents (beta). With `--format raw` the rule changes, and the path applies to the whole page.

Pass a format explicitly when working at a terminal. With no `--format`, list commands open the interactive `explore` view, which ignores `--transform` on lists. In scripts, read lists as `jsonl`.